Anthropic's SDK for Java, published under the artifact name `anthropic-java`, connects Java applications to the Claude API. Requests in this SDK follow the builder pattern: code calls `builder()` on a parameters class, chains one method per setting, and finishes with `build()`. The resulting requests can run as synchronous operations or as asynchronous ones, since the library supports both.

```java
MessageCreateParams params = MessageCreateParams.builder()
    .maxTokens(1024L)
    .addUserMessage("Hello, Claude")
    .model(Model.CLAUDE_OPUS_5_6)
    .build();
```